An events organizer, Claire, is planning a large online talk on Zoom with five speakers and hundreds of people watching. She asks her developer whether their capture tool can get separate sound and picture for the speakers and also for every member of the audience.

The developer checks the webinar note in the quickstart for Zoom Realtime Media Streams (RTMS), which is part of the partner-built Zoom plugin for Claude. It reads: "Panelists have full audio/video streams. Attendee streams may not be available individually."

The answer therefore has two halves. The five speakers join as panelists, and RTMS provides full audio and video streams for them. The audience members are attendees, and their streams may not be available one by one. Claire's developer designs the tool around panelist media and avoids depending on a separate stream for each attendee.